The availability rating for Claude Code and Cowork features has three values in a Claude Enterprise organization that has applied the HIPAA configuration, the setting that brings local sessions under its Business Associate Agreement with Anthropic. "Available" means members need no action from an Owner, although a feature inside Cowork or the Code tab of Claude Desktop becomes available only after an Owner turns on Cowork or the Code tab. "Off until an Owner turns it on" means off by default, with the switch in Organization settings. "Not available" means the feature is off and no setting enables it.